**Why would image limitations show up in a document feature? I pictured Claude's PDF support as a parser that strips out the text layer.**

That picture needs adjusting. PDF support on Claude Platform is built on Claude's vision capabilities, meaning its ability to interpret images, and each page of the PDF is processed as an image. As a result, the limitations and considerations that apply to other Claude vision tasks apply to PDFs as well. When you plan a PDF workflow, review those vision caveats as you would for an app that sends photos or screenshots. The page-as-image processing also explains a practical tip: for large files, downsampling the images embedded in the PDF can help a request succeed.